**We have uploaded files, skills and some batches under our existing Anthropic account. After we set up Claude Models on Google Cloud (Anthropic managed), will my code see them?**

It won't. Setup creates a new Anthropic organization, separate from any your company already has. Files, skills, batches and Managed Agents resources stay in the old organization, so plan to create what you need again in the new one.

Configuration doesn't transfer either. Your workspaces and Claude Console settings don't carry over, and the workspace ID that the SDK client needs (it starts with `wrkspc_`) is found in the Claude Console under Settings > Workspaces. If the old organization has a Zero Data Retention arrangement, the new organization doesn't receive that arrangement through setup.